**I read that Claude Opus 5.6 requires 30 days of data retention. How would we learn whether we're an exception, and what are the options if we aren't? We're on the Anthropic managed Google Cloud offering.**

Ask your Anthropic account representative. Claude Opus 5.6 is a Covered Model, and Covered Models require 30-day data retention unless an organization qualifies to use them under zero data retention (ZDR). Your representative can tell you whether your organization on Claude Models on Google Cloud (Anthropic managed) qualifies.

If it doesn't, two routes remain. You can keep the workloads that need ZDR on a model that has no 30-day retention requirement, or you can look at the other ways to use a Covered Model.